`thread_not_found` is an error code for message threads, the beta Claude API feature in which the API keeps a conversation so later requests send only new messages. It appears in `error.details.error_code` of a 404 error. The fix is to send the full conversation again and start a new thread. For that reason, an application that uses threads should keep its own copy of the conversation.